**What is the "happy path" example in the lead-triage skill actually showing?**

The lead-triage skill is part of Anthropic's Small Business plugin, kept in the anthropics/knowledge-work-plugins GitHub repository. Its happy-path reference example, `happy-path-triage.md`, walks through a triage of sample leads. Seven sample contacts are ranked by a priority score, measured against the owner's ideal customer profile (ICP), meaning the kind of customer the owner most wants. In the example that profile is SaaS companies with 10–50 employees. The top sample lead, Sarah Chen of Acme SaaS, scores 78 and is marked a strong ICP fit because she is evaluating for a 22-person team. The next two score 64 and 51, and the remaining four fall between 30 and 45.